A karaoke-playlist app calls Claude successfully, but the team's monitoring tool shows nothing from Anthropic's side of those calls. The developer's first instinct is to add more logging code.

OpenTelemetry export from the Claude API works without code changes. It sends spans, which are records of each model request and each tool use that the API runs, to a destination: an OTLP endpoint plus its authentication. When no API spans appear, three things need checking.

1. **Coverage.** The workspace that the app uses needs a destination that covers it, and that destination must be enabled.
2. **Timing.** Once a destination starts covering a workspace, that workspace's spans can take up to a minute to arrive.
3. **Sampling.** The app's requests may send a `traceparent` header with the sampled flag off. The API emits no span for such a request.